**Q: About to commit a new Claude Code slash command. What should I check in the header first?**

The header is the command's YAML frontmatter, and the frontmatter reference in the plugin-dev plugin's command-development skill gives a six-item validation checklist to run before committing:

- The YAML syntax is valid, with no errors.
- The `description` is under 60 characters.
- `allowed-tools` uses the proper format, for example `Bash(git:*)` rather than bare `Bash`.
- `model`, if specified, is a valid value: `sonnet`, `opus` or `haiku`.
- `argument-hint` matches the positional arguments, such as `$1` and `$2`, used in the command.
- `disable-model-invocation`, which stops the SlashCommand tool from invoking the command programmatically, is used appropriately.